Thinking titles are eligible for zero data retention (ZDR). Titles are a beta feature of the Claude Messages API that streams short lines saying what Claude is working on while it thinks. The eligibility applies to the `/v1/messages` endpoint when the thinking setting is `display: "titles"`. It comes with one condition: restrictions apply to Covered Models.